Oneteam's connector for Claude includes a group of capabilities for organisations and people on the Oneteam Employee Experience Platform. Claude can list the user's organisations along with their structure, meaning communities, teams and function groups. It can create communities, teams and function groups in bulk. It can also invite new members by email and assign them to communities and function groups. Tools in the connector include `list_my_organisations`, `get_organisation_structure`, `create_organisation_structure` and `invite_user`.